A logistics company runs a route-planning service that summarizes delivery exceptions with the Claude API. The team wants to drop static API keys and let the service prove who it is through the company's Okta organization. One engineer has done this on Kubernetes, so she searches the container for a token file and finds nothing.

She is setting up Workload Identity Federation (WIF), in which a workload trades a signed JSON Web Token (JWT) for a short-lived Anthropic access token. Platform-native providers (AWS, Google Cloud and Kubernetes) place a token inside the workload's runtime, through a projected file or a local metadata endpoint. Okta provides neither. Her service has to call Okta's token endpoint, `/v1/token` under the authorization server's issuer URL, to obtain the JWT, and then hand that JWT to the Anthropic SDK as the identity token.